**Organization policy and encryption keys for Claude Code artifacts**

Claude Code artifacts, the interactive pages Claude Code publishes from a session to claude.ai, are unavailable when HIPAA or Zero Data Retention is enabled for the organization. Customer-managed encryption keys (CMEK) are treated differently. In an organization that uses CMEK, artifacts are off by default, and they become available only if an Owner turns them on for the organization.